# The brand-style skill in Anthropic's Small Business plugin

Anthropic's Small Business plugin, published in the GitHub repository anthropics/knowledge-work-plugins, gives Claude a set of skills for helping to run a small business. One of them, brand-style, controls how the plugin's work looks and how it is delivered. It sets and updates the owner's brand look and output preferences, and every page and document the plugin produces then follows those settings automatically. On first setup it runs inside `smb-onboard`, the plugin's onboarding skill. Afterward it works on its own.

The skill is meant for any request about the look or format of what the plugin hands the owner. Typical phrases about appearance are "update my brand," "we rebranded," "change my colors" and "make the reports match our new look." Phrases about delivery include "change how you give me reports" and "I want Word docs instead."

Its procedure has five steps:

1. Show what is set now.
2. Capture the brand.
3. Preview it before saving.
4. Ask how outputs should arrive.
5. Save, with the owner's approval.

Two limits define its scope. First, brand-style changes look and delivery and nothing else, so Claude is told not to re-run the whole onboarding interview. In the skill's words, an owner who says "update my brand" is "not signing up for onboarding again." Second, a change applies from that point on. Claude is instructed not to restyle old deliverables and never to claim that past documents were updated.